# Reference: the four state variables of a Python async tools loop

The Claude Messages API doesn't report which async tool calls are running. It reads a call's state only from the conversation, so the application does the tracking. Anthropic's Python example keeps four pieces of state beside `messages`.

```python
running: dict[str, futures.Future[str]] = {}
packages: dict[str, str] = {}
last_results: dict[str, ToolResultBlockParam] = {}
stop = threading.Event()
```

**`running`** holds one future per call whose final result isn't in `messages` yet, keyed by `tool_use` id. To harvest it, block until one finishes, then remove every future that is `done()`:

```python
futures.wait(running.values(), timeout=seconds, return_when=futures.FIRST_COMPLETED)
```

With a timeout of 0 nothing blocks, and only already finished calls are gathered. A success becomes a `tool_result` that reuses the `tool_use_id`, carries the output in `content` and omits `status`.

**`packages`** uses the same keys and records what each call works on. When `future.exception()` returns an error, the result gets `"status": "failed"` and content of the form `"{package}: {type(error).__name__}: {error}"`. Stopped calls are named from it as well.

**`last_results`** remembers the results in the last `user` message while no response from Claude follows it, which happens when a response was left out, for example an empty one. New results then don't start a second message: the loop pops the last one and rebuilds it, merged by `tool_use_id`, with the newer result winning. This suits a final result that follows a first `"running"` result. Progress updates need different rules.

**`stop`** is the shutdown signal. The loop's `finally` block calls `stop.set()` and `executor.shutdown(wait=False, cancel_futures=True)`, where `executor` is the `futures.ThreadPoolExecutor()` that runs the work. Every slow tool has to quit when the event is set, along with its child processes, and should carry a time limit of its own.